**Q: What exactly is a "service account" in the Claude API? Is it like a bundle of credentials and access grants for a bot?**

It is narrower than that. A service account is a named non-human identity within the caller's organization, such as one named `ci-deploy-bot`. It is a pure identity, consisting of a name plus an organization. Authorization lives on whatever references the account, namely federation rules, which belong to workload identity federation (WIF).

The API represents it as a `ServiceAccount` object with `type` set to `"service_account"`. Through the Update Service Account endpoint, `POST /v1/organizations/service_accounts/{service_account_id}`, you can edit only its `description` and its `organization_role` (`"admin"` or `"developer"`). The `name` cannot be changed.